**Why "each tool_use must have a single result" when async calls allow several?**

*I thought the point of async tools in the Claude Messages API was sending more than one result per call. So why is my request rejected with `each tool_use must have a single result`?*

Multiple results are allowed, but a response from Claude has to sit between any two results for the same call in `messages`. This 400 error says two of them have none in between.

Sending two progress updates in a row can cause it. A subtler cause is a response that you omitted from the history, either because it was empty or because `max_tokens` cut it off. Locate the pair of results; the fix depends on whether the older one is the first running result, a progress update, or a final result.